When configuring a federation rule's expected audience, there are two ordinary options: set it to `https://api.anthropic.com`, or do not match on audience at all. That URL is the default audience Claude Code Action uses when it asks GitHub for the OIDC token in Workload Identity Federation. A rule that expects some different audience is the single case for setting the action's `anthropic_oidc_audience` input.